Running a Mastodon poll involves a neutral draft and a plan for reading the results, with attention to the instance's limits, to single-choice versus multiple-choice semantics, to participant privacy and to self-selection bias. According to the Claude marketplace listing for Mastodon Posts Skills - Automations.app, the skill in that plugin that prepares such drafts and interpretation plans is mastodon-community-feedback-poll.